Two Model Context Protocol servers that do the same job can both stay listed, and so can a server that provides or contains adult content. Removal begins when one server is submitted repeatedly under different names, which counts as spam, or when content is obscene, which counts as illegal content. These distinctions are made by the moderation policy of the official MCP Registry at `registry.modelcontextprotocol.io`, which is currently in preview.